`org_members_exported` is an activity type listed by `GET /v1/compliance/activities` in the Claude Compliance API. It records that the organization's members list was exported as CSV. The object has no type-specific fields and carries only the common set: `type`, `actor`, `id`, `created_at`, `organization_id` and `organization_uuid`. Of these, `actor` is the one field that is not optional.